**Our main AWS account already runs Enterprise Frontier Safeguards for our internal Claude usage, and another has zero data retention. Can I reuse either one to become an EFS platform on Amazon Bedrock?**

Use neither of them. The steps for becoming an Enterprise Frontier Safeguards (EFS) platform, a company that offers EFS to the customers it serves through Bedrock, include turning off both EFS and Enterprise Data Controls at the account level. On your main account, that would switch off the EFS your own traffic relies on. On the other account, the same change could end its zero data retention. Choose an AWS account for customer traffic that has no EFS for your own traffic and no zero data retention.